A reader who finds an internal-looking auto insurance manual in the Claude Cookbooks, complete with exclusion codes such as EXCL-12, appeal deadlines and payment thresholds, is looking at invented material. None of those figures should be taken as the practice of a real insurer, because the company named in the manual, Acme Insurance, is fictional. Anthropic keeps the text as sample data in the `cost_optimization` folder of its anthropics/claude-cookbooks repository on GitHub, under the path `cost_optimization/assets/policy_manual.md`.